**Signed in to the service and got sent back to Claude. How can I tell whether the connector actually connected?**

Check the list of your connectors at https://claude.ai/customize/connectors/yours. When sign-in has finished and you're back in Claude, a successfully connected connector appears in that list with no **Connect** button. The missing button is the sign to look for.

From that point the connector, which links Claude to the outside app or service, is available in your conversations on the web, desktop and mobile. To put it to use, select **+** in the message box of a chat, find it under **Connectors** or **Plugins**, and make sure its toggle is on.